`managed-agents-2026-04-01` is the beta header for Claude Managed Agents session calls. The SDK sets it automatically on all `client.beta.sessions.*` calls, including `client.beta.sessions.create` and `client.beta.sessions.events.send`. Outcomes, the feature that runs an iterate -> grade -> revise loop against a rubric, require no additional header beyond this one.